**Pairing session: reading the worker file**

Jonah's first task was to learn the TypeScript worker behind the team's self-hosted Claude Managed Agents environment, which executes the agent's tools on the team's servers. Mei opened the file.

```typescript
import Anthropic from "@anthropic-ai/sdk";
import { EnvironmentWorker } from "@anthropic-ai/sdk/helpers/beta/environments";

const environmentKey = process.env.ANTHROPIC_ENVIRONMENT_KEY!;
const environmentId = process.env.ANTHROPIC_ENVIRONMENT_ID!;
const client = new Anthropic({ authToken: environmentKey });
const ctrl = new AbortController();
process.once("SIGTERM", () => ctrl.abort());
process.once("SIGINT", () => ctrl.abort());

await new EnvironmentWorker({
  client,
  environmentId,
  environmentKey,
  workdir: "/workspace",
  signal: ctrl.signal
}).run();
```

"When does `run()` return?" Jonah asked.

"It loops until cancelled. SIGTERM or SIGINT aborts the controller whose `signal` we passed in."

"No tools are listed."

"`EnvironmentWorker` uses the built-in toolset by default. To add or swap tools, you drop a level: make an `AgentToolContext` with a working directory, client and session ID, call `betaAgentToolset(env)`, and hand the tools to `tool_runner()`. Python names the builder `beta_agent_toolset(env)`."

"Anything to watch with a custom tool?"

"Upgrade the SDK serving it before you set `auto` or `always_ask` on it."

Jonah pointed at a folder under `/workspace/skills/`. Mei explained that skills attached to the agent are downloaded to `{workdir}/skills/<name>/` before tool calls begin, and that `AgentToolContext` does the download when it has `client` and `session_id`.

"And the scripts are already executable?"

"The SDK and the `ant` CLI mark them so. If we ever write our own skill download, setting permissions becomes our job."